**Q: Can I upload `managed-mcp.json` in the claude.ai admin console with our other server-managed settings? If not, where does it go?**

You can't set it through server-managed settings. In Claude Code, `managed-mcp.json` defines a fixed set of MCP servers and has exclusive control over them, and it lives in a system path on the machine. Those paths are:

- `/Library/Application Support/ClaudeCode/`
- `/etc/claude-code/`
- `C:\Program Files\ClaudeCode\`

Deliver the file with MDM, GPO, fleet management, or any process that runs with administrator privileges. If you need something that server-managed settings can carry, `managedMcpServers` qualifies, though it provides remote servers alongside users' own instead of taking exclusive control.